**Q: Am I right that the roadmap-update skill in Anthropic's product-management plugin prefers a smaller roadmap you can actually hit over an ambitious one?**

Yes. The skill's wording is that it is "better to commit to fewer things and deliver reliably than to overcommit and disappoint." That preference comes with an instruction for Claude when it helps build or revise a roadmap: flag capacity issues early. If the roadmap holds more work than the team can handle, Claude is told to say so rather than stay quiet. A product manager using the skill should hear about an overloaded plan early on, while there is still room to trim the list of commitments.